During code review on a subtitle-translation product, a teammate asks which beta header lets Claude keep working while a long translation batch runs. He has searched for one and switched the call to the beta client just in case.

No such header exists. Async tools on the Claude Messages API, where a slow call gets a `tool_result` with `status: "running"` now and another `tool_result` later, need neither a beta header nor `client.beta.messages.create`. The ordinary call is enough, shown here in Python with the required wait tool:

```python
tools = [translate_tool, {"type": "wait_20261101", "name": "wait", "max_wait_seconds": 600}]
response = client.messages.create(model="claude-opus-5-6", max_tokens=16000, tools=tools, messages=messages)
```

The beta call matters only if the team combines async tools with a beta feature, such as server-side `fallbacks`. In that case the code calls `client.beta.messages.create` and sends the beta header belonging to that feature.